**Q: We advertise on Instagram and on Google. What does the Windsor.ai for CRM & Pipeline plugin give Claude for working with those two accounts?**

Each has its own skill, and both skills work through Windsor.ai. The `facebook-ads` skill analyzes and manages Meta Ads, which covers Facebook and Instagram ad placements, so your Instagram ads fall under it despite the name. It handles campaign, ad set or ad metrics. The `google-ads` skill analyzes and manages Google Ads, including campaign, ad group or keyword metrics such as cost, impressions and clicks. Both skills are described as managing the ads as well as analyzing them.